The header `server-side-fallback-2026-07-01` has to accompany the `fallbacks` field, because server-side fallback, which retries refused Claude requests on another model, is in beta. Without an accepted `server-side-fallback` beta, the request fails with a 400 `invalid_request_error`:

```text
fallbacks: Extra inputs are not permitted
```

Identical text comes back from a platform that doesn't take the field at all. In that situation the alternative is client-side fallback.